**A personal break from Claude Tag's private suggestions**

To stop seeing the cards labeled "From Claude, only you can see this" in Slack without affecting colleagues, use a personal mute. It lasts 7 days, covers all channels in your organization, and leaves other people's private suggestions on. The control is in the **⋯** menu of a suggestion and is called **Mute for a week**; choosing it opens that channel's Configure page. If you want Claude Tag's suggestions back sooner, any channel's Configure page shows a "Suggestions muted for you" bar with **Unmute**.